Running the tests of the Anthropic SDK for Java against a target other than the mock server is possible with one setting. Ordinarily most tests in the anthropics/anthropic-sdk-java repository use a mock server built from the OpenAPI spec, which `./scripts/test` starts and stops. The repository's CONTRIBUTING.md says that a contributor who wants a different target sets `TEST_API_BASE_URL`.